**Q: How could hooks keep track of whether tests ran during a Claude Code session, given that this spans several events?**

The hook-development reference in Anthropic's plugin-dev toolkit shows a cross-event workflow using three events. A SessionStart hook writes 0 to `/tmp/test-count-$$` and `/tmp/build-count-$$`. A PostToolUse hook adds one to the test count when the tool is `Bash` and its `.tool_result` contains "test":

```bash
input=$(cat)
tool_name=$(echo "$input" | jq -r '.tool_name')

if [ "$tool_name" = "Bash" ]; then
  command=$(echo "$input" | jq -r '.tool_result')
  if [[ "$command" == *"test"* ]]; then
    count=$(cat /tmp/test-count-$$ 2>/dev/null || echo "0")
    echo $((count + 1)) > /tmp/test-count-$$
  fi
fi
```

Finally, a Stop hook reads the test count and verifies it.